Validating a Zoom Video SDK Flutter app across two devices in practice calls for seven controls and views. The app needs a way to join and leave the session, mute and unmute the local microphone, turn local video on and off, switch cameras and toggle the speaker, and it needs video tiles for remote participants plus a timestamped event log panel. Together these form the minimum realtime media UX checklist in the partner-built Zoom plugin of the anthropics/knowledge-work-plugins repository.